**Q: I'm new to plugins. I packaged our MCP server as a `.mcpb` file and referenced it from the plugin in our repo, but Claude Code never starts the server. What should I do differently?**

Change how the server is declared. For a project-scope plugin, one checked into the repository, Claude Code skips any MCP server declared as an MCP bundle, which means a `.mcpb` or `.dxt` file. It also skips a server declared from a file that sits outside the plugin directory.

Declare the server inline, or put it in a `.mcp.json` inside the plugin's own directory. A server declared either way still goes through per-server approval, just as servers in a project `.mcp.json` do.